**Why a host without a sandbox can still get Claude Code installed**

An admin may find Claude Code installed on an SSH host where Claude Desktop refused the Code session, or learn that a `SessionStart` hook or an MCP server ran there. This matches how refusal works. The sandbox check is done by Claude Code on the host itself, so Claude Desktop connects and installs it even on hosts that end up refused, and those hooks and servers can start before Claude Code quits. The setting behind such refusals is `sshHostSandboxUnavailable` with the value `refuse`, and it is no guarantee that all activity on the host is sandboxed.